Fatima's internal assistant at a consulting firm might be asked for a spreadsheet, a slide deck or a PDF. Fearing a huge prompt, she wrote a router that guesses the format and sends the message to one of three separate endpoints.

A single Claude API request with several Skills can replace it. Skills are packages of instructions, code and resources that Claude loads on demand. According to the Claude Cookbook Skills tutorial of October 14, 2025, each one costs only its metadata (name plus description) until it is actually used, so listing several does not bloat the prompt. With the Anthropic Python SDK's beta API:

```python
response = client.beta.messages.create(
    model="claude-sonnet-4-6",
    max_tokens=4096,
    container={"skills": [
        {"type": "anthropic", "skill_id": "xlsx", "version": "latest"},
        {"type": "anthropic", "skill_id": "pptx", "version": "latest"},
        {"type": "anthropic", "skill_id": "pdf", "version": "latest"},
    ]},
    tools=[{"type": "code_execution_20250825", "name": "code_execution"}],
    messages=[{"role": "user", "content": "Create a client summary PDF"}],
    betas=["code-execution-2025-08-25", "files-api-2025-04-14", "skills-2025-10-02"],
)
```

A Skill that gets used loads in full, at about 5,000 tokens.